# Questions and answers: streaming in Claude API agent loops

**What does streaming deliver?**
The Claude API sends the reply as a series of events during generation. Each event holds the next piece of text or tool input, and the application shows it on arrival.

**When should an application stream?**
Whenever a user watches the reply arrive. Reading starts at the first token, which shortens the perceived wait even if the reply finishes at the same moment it otherwise would.

**What changes in the Anthropic Python SDK?**
One call. Replace `create()` with `client.messages.stream()`, iterate over `text_stream`, and collect the full message at the end:

```python
with client.messages.stream(**request) as stream:
    for text in stream.text_stream:
        print(text, end="", flush=True)
    message = stream.get_final_message()
```

**Can streaming cut real time as well as perceived time?**
In an agent loop it can. The tool calls in a reply come one after another, and each is fully streamed before the reply as a whole ends. The loop can launch a tool the moment its call arrives. Do this when replies carry several tool calls.

**How is fine-grained tool streaming different?**
It streams each tool's input while the input is being written. The caveat is that the input may not be valid JSON until it is complete.

**Why does a streaming agent on Opus 5.5 or Sonnet 5.5 go silent between tool calls?**
Both models write short progress updates between tool calls, and those updates arrive as thinking. The thinking `display` field defaults to `"omitted"`, so an interface left on the default receives none of them. The `"updates"` value returns the notes in readable form while the reasoning stays hidden. It is in beta and requires the `thinking-display-updates-2026-08-18` header.